The process-optimization skill in Anthropic's Operations plugin specifies the output that Claude should deliver after analyzing a business process. The instruction reads: "Produce a before/after process comparison with specific improvement recommendations, estimated impact, and an implementation plan." The skill is defined in `operations/skills/process-optimization/SKILL.md` in the GitHub repository anthropics/knowledge-work-plugins.